**Lifting the cap to cancel restarts the work**

A doctoral student's literature review tool runs out of its spending allowance. She decides the search was too broad and clicks Cancel. The app raises the limit so it can tell the agent to quit, and usage climbs again.

In Claude Managed Agents (beta), the search is a workflow run, a background execution of an agent-written program. At the session's budget, open runs pause and a `user.message` returns 400 while the session is `idle` with `budget_reached`. Raising or removing the budget opens the way for the message, but the same change resumes the runs that the budget paused, whatever the reason for it. Runs that an interrupt also paused are the exception and don't resume this way.

The app should send the `user.message` asking the agent to stop its runs right after the budget change, then watch for `result` `{"type": "stopped"}`.